Displaying text fragments and partial JSON from a Claude stream in Go means identifying the event type first and the delta type second. With the Go SDK's beta tool runner in streaming mode, text arrives in the `Text` field of `anthropic.BetaTextDelta`, and JSON pieces in the `PartialJSON` field of `anthropic.BetaInputJSONDelta`. Both sit inside `anthropic.BetaRawContentBlockDeltaEvent`. The message stop event is used below to end the line. Nested type switches on `AsAny()` do the sorting.

```go
switch eventVariant := event.AsAny().(type) {
case anthropic.BetaRawContentBlockDeltaEvent:
	switch deltaVariant := eventVariant.Delta.AsAny().(type) {
	case anthropic.BetaTextDelta:
		fmt.Print(deltaVariant.Text)
	case anthropic.BetaInputJSONDelta:
		fmt.Print(deltaVariant.PartialJSON)
	}
case anthropic.BetaRawMessageStopEvent:
	fmt.Println()
}
```